**Why a plugin version that worked can become blocked later**

A plugin version with a bad stored scan result may cause no trouble for a while and then start being withheld. One explanation is that content scanning was off, a state in which scans normally block nothing, and someone has since enabled it. From that point the stored result takes effect. You cannot detect this setting by reading Plugins API responses, since none of the fields show it. Treat blocking results as real unless you know for certain that content scanning is off.